**No reminders and no filing from the clinic deadline tracker**

A law school clinic student should not expect a pushed reminder before a due date, or expect a document to be filed or served, from the legal-clinic plugin in anthropics/claude-for-legal. Warnings show up only in a report that someone runs, and getting papers filed is work done outside the plugin. Scheduling by cron is described as a possible later addition, conditional on a professor explicitly opting in, clinic by clinic. These limits are stated by the plugin's date-tracking skill, `/deadlines`.